`open_items` is the list in the international-expansion skill's YAML tracker (employment-legal plugin, Anthropic's claude-for-legal repository) that holds the outstanding work. Each entry has eight fields:

```yaml
open_items:
  - id: 1
    category: [structure / tax / finance / hr / outside-counsel / compliance]
    item: "[what needs to happen]"
    owner: "[function or person]"
    status: [open / in-progress / done / blocked]
    due: [ISO date or null]
    questions:
      - "[specific question drafted in Steps 2-4]"
    notes: ""
```

The `owner` can be a function or a person, `due` can be null, and `questions` lists the specific questions drafted in Steps 2-4 of the skill's workflow.